A chess-coaching app chats casually about openings, then has to analyse a tangled endgame in the same conversation. Its developer's workaround starts a second conversation with different settings whenever a hard position arrives.

Per-message `effort` replaces that: a system message's `output_config` changes the effort level within the conversation. On Claude Models on Google Cloud (Anthropic managed) it is in beta on ten models:

- Claude Opus 5, Claude Opus 5.5, Claude Opus 5.6
- Claude Sonnet 5.5, Claude Sonnet 5.6
- Claude Haiku 5.5
- Claude Fable 5.1, Claude Fable 5.2
- Claude Mythos 5.1, Claude Mythos 5.2

The feature's beta name is `mid-conversation-output-config-2026-07-01`. On Claude Sonnet 5.5 and Claude Haiku 5.5 it works only with thinking on: `between_tools` on the first or `disabled` on the second returns a 400. The app's model must be on this list.